# How to Get a New Project Going in Claude Code

These steps prepare a project for Claude Code, Anthropic's agentic assistant for the terminal, and end with a first task.

1. **Check the installation.** Run `/doctor`. This built-in setup checkup diagnoses installation and configuration issues and can also fix them.

2. **Create project instructions.** Run `/init` to generate a starter CLAUDE.md, the file that holds your persistent instructions for Claude.

3. **Know the mode you start in.** A permission mode sets what Claude can do without asking. Interactive terminal and VS Code sessions begin in Auto mode on Claude Code v2.1.283 or later. On earlier versions, Auto is the built-in start only for Pro, Max, Ultra and Team plans. In Auto, a background classifier reviews most actions and blocks the risky ones instead of prompting you.

4. **Allow the commands you trust.** Add specific commands such as `npm test` or `git status` to `.claude/settings.json`, and Claude stops asking about them each time. Settings exist at several scopes, from organization-wide policies down to personal preferences.

5. **Ask when you are unsure.** Claude Code can teach you how to use it. Questions like "how do I set up hooks?" or "what's the best way to structure my CLAUDE.md?" get an explanation.

6. **Hand over a task.** Describe the problem and point to the relevant area, for instance that checkout fails for users with expired cards and the code is in `src/payments/`, then ask Claude to investigate and fix it. Choosing files and commands is Claude's job, so you can leave those out.